# Worked example: checking three Claude Code setups

An Owner of a Claude Enterprise organization is sorting out how three members run Claude Code. The organization has applied the HIPAA configuration, which brings local sessions under its Business Associate Agreement (BAA) with Anthropic. For each setup the Owner asks two questions separately: can the member use it, and does the BAA cover it? A yes to the first doesn't imply a yes to the second, and protected health information (PHI) may go only into a setup rated Covered.

**Member 1 runs Claude Code through Amazon Bedrock.** The setup is available and works. Its sessions, however, run without the HIPAA configuration, and the BAA doesn't cover them, because local mode is covered only when Claude Code connects directly to Anthropic. The verdict would be identical for Google Cloud's Agent Platform, Microsoft Foundry, an LLM gateway or a custom base URL. PHI stays out.

**Member 2 wants the Code tab of Claude Desktop, but it is off.** Here the ratings run the other way. The Code tab is covered under the BAA but disabled by default. The Owner opens **Organization settings > Claude Code** and turns on **Desktop**, after which the member can use it.

**Member 3 wants to launch a cloud session from Claude Desktop.** Starting from the desktop app doesn't make a cloud session local. Claude Code cloud sessions are not available under the configuration, whether they begin in Claude Desktop, in Claude Code on the web or with this command:

```
claude --cloud
```

The same holds for Claude Code in the Claude mobile app, Cowork in the cloud (web or mobile), cloud scheduled tasks and self-hosted environments on the organization's own infrastructure.